**No Owner or Claude Ship admin available**

A team that has neither an Owner nor a Claude Ship admin at hand can still remove Claude's approval check from a single repository by editing files. All policy files, including the root one at `.claude/approvals.yml`, come off the default branch. An organization policy, where one exists, needs an edit too. In its config repository, each rule gets an exclusion:

```yaml
paths:
  # existing entries
  - "!org:<repository>/**"
```

Together these edits turn off Claude Approvals for that repository.